A web developer whose whole project is in JavaScript opens Anthropic's pdf skill, at `skills/pdf/SKILL.md` in the anthropics/skills GitHub repository, and sees only Python and shell examples. He wonders whether anything there applies to his language, and where to turn when a PDF step fails.

The skill, which Claude loads for PDF work, keeps that material in a separate file named REFERENCE.md. Its Next Steps list points to that file for three things: advanced pypdfium2 usage, JavaScript libraries such as pdf-lib, and troubleshooting guides. The main guide describes its own scope as essential PDF processing operations using Python libraries and command-line tools, which explains why he found no JavaScript in it. He goes to REFERENCE.md for pdf-lib and for troubleshooting. Form filling is directed elsewhere, to FORMS.md.